**Why a collector receives repeat policy failures from Claude Desktop**

A second report of a missing policy limit from the same Claude Desktop installation has a specific trigger. The app may have restarted with a limit still absent, a limit may have gone missing after an earlier passing check, or different limits may have dropped out of the Claude Code managed settings. Apart from those cases, the first discovery produces one report for Claude tab sessions and one for Code sessions. Each report is a `desktop_local_policy_check_failed` event.